**Our Sign in with Claude app is in review right now and I need to edit the callback URLs. Do I have to prove the domains of all of them first?**

No, only some. While a Sign in with Claude OAuth app (beta) is under review, every kind of redirect URI change, including removing or reordering, needs the app's homepage on a proven domain, one verified with a DNS TXT record in the Claude Console. Each new URI must be on a proven domain too, unless it's local, meaning on `localhost`, `127.0.0.1`, or `[::1]`. Redirect URIs that are already registered need no proof, so an existing callback on an authentication vendor's domain can stay as it is.